**Approving the second request first**

Say two requests are pending and you allow the newer one. It can begin running while the older request remains unanswered, because the earlier wait doesn't hold it back. Logic that assumes calls start in the order they were made can break here. This any-order behavior applies to calls needing confirmation under async tools, where an agent in Claude Managed Agents calls tools from scripts. The feature is in beta, using the `managed-agents-2026-04-01` header.